**Postmortem: four faults in a first OCSF converter (hypothetical case)**

*Background.* A security team wrote a converter that turns `org_security_control_attestation_updated` activities, which are Security posture activities from Anthropic's Compliance API, into Open Cybersecurity Schema Framework (OCSF) 1.6.0 events. A review after the first month found four departures from Anthropic's mapping.

*Fault 1: renewals could not be counted.* The `action` values `changed` and `renewed` both produce `activity_id` `3` (Update) and `type_uid` `300403`. The converter discarded `action` after the lookup, so the two kinds of event looked alike. Fix: copy `action` unchanged to `unmapped.action`.

*Fault 2: attestations were shown as passed checks.* The converter translated a `status` of `completed` into `status_id`. An attestation is what a person states about a security control, and no check produces it, so `status` must not become `status_id` or any pass or fail value. Fix: write `status` to `entity.data.status`, and write the value from before the change, `previous_status`, to `unmapped.previous_status`.

*Fault 3: priority was baked into events.* The converter raised `severity_id` on events that the team considered urgent. The mapping fixes `severity_id` at `1` (Informational) for all events. Fix: move the priority into the detection rule that raises the alert.

*Fault 4: data was lost and nulls were written.* Fields that the handler did not recognize were dropped, while `null` activity fields were emitted as `null` attributes. Fix: keep every field that lacks an OCSF attribute, recognized or not, inside `unmapped` under its Activity Feed name (as with `unmapped.actor.type`, which comes from `actor.type`), and omit an OCSF attribute entirely when its activity field is absent or `null`.